Each year a crisis-planning consultant walks a manufacturer's staff through the same rehearsal: one serious flaw, one working attack, one bad Monday. A client asks whether that scenario is still hard enough. Anthropic's post "Preparing your security program for AI-accelerated offense" suggests it may not be. It notes that the standard tabletop exercise assumes one critical CVE (Common Vulnerability and Exposure) with a working exploit hits on a Monday, and says that, given the improved AI capabilities Anthropic is seeing, this might be unwise. Its recommendation is a tabletop for five simultaneous incidents. To truly stress-test responses, the post says, a team should run the version in which five incidents hit in the same week. The consultant would rewrite the scenario so that all five land within one week.